Every person able to commit to an attached repository can instruct the agent, by way of the skills in `.claude/skills`. In self-hosted Claude Managed Agents, the check that addresses this is reviewing who can commit before you attach the repository to a session. A server setting can stop the server from directing agents to those skills, but they remain readable in the clone. That setting is `git.repository_skills`, with the value `false`.